Requests that carry the server API key of a self-hosted Claude Managed Agents server can reach every Files API file, whoever uploaded it and whichever session it belongs to. That matches the reach of administrators. It differs from the `developer` and `user` roles, whose holders reach only their own uploads and the files of sessions that they can read. The Files API is in preview on self-hosted servers, and requests that upload, list, read, download or use a file must include the `self-hosted-files-2026-12-09` beta, or the server returns a `400` error.